**I've been parsing Skill versions as timestamps, like `"1759178010641129"`. Still valid?**

Only under the `skills-2025-10-02` beta header. That beta identified versions by epoch-microsecond strings and exposed the newest one as `latest_version`. The current Claude Skills API, called without the header, uses version IDs such as `"skver_01AbCdEfGhIjKlMnOpQrStUv"`. They appear in URLs and in the Skill's `latest_version_id` field.

Where you stored an epoch-microsecond value, store the version's `id` instead, or use `latest`. IDs captured during the beta with the `skill_version_` prefix are still accepted as input. To resolve the newest version in a single call, use:

```
GET /v1/skills/{skill_id}/versions/latest
```